**Items that arrive turned off after an import**

A plugin uploaded through the **Code** tab while the app was older than version 4.23118.0 needs a fresh upload on the new device, because it is left behind. Other uploaded plugins come across, along with skills the user saved and scheduled tasks, but each stays off until the user chooses to turn it on. A scheduled task that is on for both devices runs on both. This is how the zip-file export in Claude Desktop on third-party (3P) handles these items.